**Briefing: the Confident AI Client plugin**

Confident AI Client is a plugin listed in the Claude marketplace. Its listing page is claude.com/marketplace/plugins/confident-ai-client.

*What the plugin provides.* According to the listing, Confident AI Client consists of skills for administering Confident AI. The listing describes that administration as programmatic, meaning that it is done through code.

*What the skills work with.* The skills use the Confident AI Admin SDK. SDK stands for software development kit, and the listing gives this kit's identifier as `confidentai`.

*What the skills manage.* The listing names six kinds of Confident AI resources:

1. Organizations
2. Projects
3. Members
4. Roles
5. Governance policies
6. API keys

*How the names fit together.* Three similar names appear around this plugin, and each refers to something different. "Confident AI Client" is the name of the marketplace plugin, and `confident-ai-client` is the form of that name at the end of the listing's address. "Confident AI Admin SDK" is the kit that the plugin's skills use, and `confidentai`, written as one word with no hyphens, is the identifier of that SDK.